**Deciding how Claude behaves when Slack guests are in a channel**

An organization that has guests in some of its Slack channels can choose whether Claude answers there and how much access it carries while answering. There are three choices: keep Claude out (Restrict), let it reply with channel-only access while a guest is present (Channel only), or let it reply with its full configured access (Allow). In Claude Tag, Anthropic's Slack integration in beta for Team and Enterprise plans, the control for this is called "Allow Claude to respond to guests."